**The Product Legal Currency Watch: a reference file that expects to age**

Anthropic's claude-for-legal GitHub repository contains a product-legal plugin for launch review, marketing claims review, feature risk assessment and quick triage. One of its reference files, `references/currency-watch.md`, is titled "Product Legal Currency Watch". Its premise is that product and consumer protection law moves, so it collects the areas most likely to have changed since model training. It covers four:

1. Children's online safety
2. Platform and intermediary liability
3. FTC §5 and dark patterns
4. AI transparency and synthetic content

The file carries a last-verified date of 2026-05-10 and calls itself current as of May 2026. That date governs how the rest may be used. A skill that reads the file is told to look at the date before anything else. Once it is more than 90 days old, the file counts as stale and every entry has to be verified before anyone relies on it. The reasoning is stated directly: "A stale watch list is worse than no watch list — it looks current while being wrong." In the stale case, the skill is to say when the list was last verified and to explain that it is treating the list as a checklist of areas to search, not as a source of current status.

Two further rules keep the file tied to practice. The first applies to output: a launch review that cites a rule, an effective date or an enforcement posture should add the note "This area moves — verify at [source]. See `references/currency-watch.md`." The second applies to maintenance: whoever updates any entry must also change the last-verified date at the top.